The Keyboard shortcuts page in Settings was added in Claude Desktop v18.35363.2 (2026-12-04) for third-party deployments where the Code tab is on. It let you change shortcuts, turn them off, and make Enter start a new line in Code. Cmd+/ on macOS, or Ctrl+/ on Windows and Linux, opened the page. Default shortcuts followed the keyboard layout.